# Troubleshooting: Validation Error from the Message Batches API

**Symptom.** Request parameters that were written for the synchronous Messages API return a validation error when they are included in a Message Batch, the asynchronous group of requests that the Message Batches API processes.

**Cause.** A small set of Messages API parameters is unsupported in batch requests. Check each request for the following.

| Found in the request | Reason for rejection | Fix |
| --- | --- | --- |
| `stream: true` | Results are delivered as one file, not streamed | Remove it |
| `speed` | Fast mode adjusts synchronous latency, which is irrelevant to asynchronous work | Remove it |
| `fallbacks` | Server-side fallback doesn't apply to batches | Remove it and retry refused requests another way |
| `max_tokens: 0` | Cache pre-warming isn't supported in a batch | Set `max_tokens` to `1` or more |
| `status` on a `tool_result` block, or the `wait_20261101` tool | Async tools aren't available in batch requests | Remove the field and the tool |
| `server_timeout_minutes` (beta) | Batch requests run with the default server timeout | Remove it |

**About `max_tokens: 0`.** This setting is used for cache pre-warming, which writes a prompt cache entry ahead of a follow-up request. An ephemeral cache entry written during batch processing would likely expire before that follow-up ran, which is why the setting is refused.

**About async tools.** Two separate items trigger the error, so look in both places: the tools that the request declares, for `wait_20261101`, and its `tool_result` blocks, for a `status` field.